**Which timing to record per task**

A task in a Claude API app may involve several model calls, so an eval needs a rule for the single number stored per task. The rule follows the wait being optimized. For time to finish, the number is the seconds taken by the entire task. For a metric based on the first token, it comes from the first call only. In a latency-focused eval hill-climb, that number is written to the `latency_s` field of the task's result row.